To slim down a container image for a language school's class-booking agent, an engineer plans to delete a build step that makes an empty `/workspace` folder. Nothing is ever copied into it at build time, so the step looks useless.

The step should stay. The image runs `EnvironmentWorker`, the SDK worker class (Python, TypeScript and Go only) that serves tools in a Claude Managed Agents (beta) self-hosted sandbox, and its working directory must exist before the worker starts. In this Python worker the path is set by an argument to `EnvironmentWorker`:

```python
workdir="/workspace",
```

That is the directory used in the samples for custom tools, which are tools your own code runs. Whichever path `workdir` names, create it first, whether in the image or in a startup step, and launch the worker afterward.